Where does the repository go when an agent needs code at `/workspace/repo`? In the Claude Managed Agents beta, it is specified at session creation rather than in the agent definition. You describe the repository with its URL, a target directory and a GitHub token, then hand that description to the session along with an existing agent and environment. In Python, the parameter that receives it is `resources` on `client.beta.sessions.create`.

```python
repo = {
    "type": "github_repository",
    "url": "https://github.com/org/repo",
    "mount_path": "/workspace/repo",
    "authorization_token": "ghp_your_github_token",
}

session = client.beta.sessions.create(
    agent=agent.id,
    environment_id=environment.id,
    resources=[repo],
)
```